Getting ahead of a solicitation, instead of scrambling after it, depends on agency forecasts, and a quarterly review suffices to catch them. Slow grant cycles mean a daily look finds nothing most days, so weekly suits grants and most contracting. Only where speed is the whole advantage, in high-volume commodity feeds like the Defense Logistics Agency's DIBBS bid board, is a daily check recommended. This schedule is from `opportunity_sources.md` in the grant-rfp-writer skill of Anthropic's Small Business plugin.